Matching every Bash command in a Claude Code permission rule takes just the tool name, `Bash`. Narrower matches add parentheses: commands that start with `npm run` are written `Bash(npm run *)`, reads of the `.env` file are `Read(./.env)`, and fetch requests to example.com are `WebFetch(domain:example.com)`. Each string can be placed in the `allow`, `ask` or `deny` array of the `permissions` object, since the three use one syntax. The two shapes are known as `Tool` and `Tool(specifier)`.